**Q: A teammate says any credential from any of our Anthropic organizations will do for EFS onboarding calls. True? And is anything else required up front?**

Your teammate is mistaken. The credential for Enterprise Frontier Safeguards (EFS) onboarding calls has to come from the organization that carries your customers' traffic, and it needs the Developer role or higher.

That credential is one of four prerequisites for onboarding a customer. The other three are:

* An organization that is already set up to offer EFS.
* Anthropic's eligibility list, in its newest version.
* The matching script, together with its instructions, which your Anthropic account team supplies.

The list and the script are unnecessary only when Anthropic has told you that your customers apply to it directly.